**Q: I'm new to .NET and on Windows. How do I start the project for the C# MCP weather server? Are the commands different from the Mac ones, and do I have to use a terminal?**

The commands are identical on Windows, macOS and Linux. With the .NET 10 SDK or higher installed, make a folder, move into it and initialize a console project:

```bash
mkdir weather
cd weather
dotnet new console
```

That leaves you with a new C# project for your Model Context Protocol (MCP) server, which you can open in the IDE you prefer, for example Visual Studio or Rider. If you'd like to skip the command line for this step, the Visual Studio project wizard is an alternative way to create the C# application.